**Okay, my mcp-builder evaluation finished and I have a report open. What am I actually supposed to do with it?**

The MCP Server Evaluation Guide, part of the mcp-builder skill in Anthropic's anthropics/skills GitHub repository, names four purposes for reviewing the report from `scripts/evaluation.py`. You see which questions passed and which failed. You read the feedback that the agent, the model answering the questions, gave on your tools. You identify areas for improvement. Then you iterate on the design of your MCP server. This review is the last step of the guide's example workflow, where the report is a file called `github_eval_report.md`.